**Documenting tool arguments and making them optional in SDK v2**

All that a model learns about an individual MCP tool argument is the `description` in that argument's JSON Schema, and in v2 of the MCP TypeScript SDK this string is supplied through Zod's `.describe()`. A second need is an argument that callers may omit but that the handler can always count on having; Zod's `.default()` provides it. In the line below, a caller can leave out `offset` and the handler still receives a value for it.

```typescript
offset: z.number().int().min(0).default(0).describe("Number of matches to skip, for pagination"),
```